**Sources named in Claude Code's managed settings parse error**

`Managed settings document could not be parsed as a JSON object` is preceded by the name of the source that failed. In Claude Code, that source is one of these:

* the path of `managed-settings.json`, such as `/Library/Application Support/ClaudeCode/managed-settings.json`, or of a drop-in file under `managed-settings.d`
* the macOS managed preferences profile, shown as `per-user managed preferences` or `device-level managed preferences`
* the Windows registry value, shown as `Registry: HKLM\SOFTWARE\Policies\ClaudeCode\Settings`